**Reviewer's questions for a Pitch Agent deck**

These questions draw on the formatting standards of the pitch-deck skill in the Pitch Agent plugin, which Anthropic publishes in its `anthropics/financial-services` GitHub repository.

**Is any visual undersized?** The standards name four warning signs: a chart that uses a small fraction of the space available, unreadable text labels, large empty areas around the visual, and a visual that appears as a "thumbnail".

**Did the Excel tables arrive cleanly?** Only the formatted table belongs on the slide, without source data or calculations. It should occupy its full section, its columns should be wide enough that text is not truncated, and its colors, borders and fonts may need adjusting after the paste.

**Are the arrows shapes?** Where arrows or flow indicators are used, they should be PowerPoint shape objects built with the shape tools or XML shape elements. Characters like → and ⟹ should be absent from the final presentation. XML details are in the skill's `xml-reference.md`.

**Do font sizes agree?** Find all text boxes at the same hierarchy level and check the size in each. If one differs, adjust all of them to match, choosing the larger size when the content fits and the smaller size consistently when it does not.

**Do the five constant principles hold?** Whatever the template, text must be readable against its background and tables must be actual table objects. Content should fill the available space appropriately, parallel elements should share consistent formatting, and charts and images should be properly sized.